**Q: Setup for the ip-legal plugin is done and I have no idea where to start. Does it recommend anything?**

It does. After writing the practice profile, the `cold-start-interview` skill in Anthropic's ip-legal plugin (claude-for-legal repository) asks, "Want to see what I can help with?" If you say yes, it shows a tailored list of what the plugin does and suggests running `/portfolio` first, calling it the fastest read on whether the plugin's portfolio register matches the real one. The offer is meant to solve two problems at once: not knowing what to do first, and not knowing what the plugin can do. It is skipped if you already named a concrete first task during the interview.